The message `adaptive thinking is not supported on this model` tells you that the Claude model in your request offers extended thinking only. Extended thinking is deprecated, so the lasting fix is to switch to a model that has adaptive thinking, the mode where Claude skips thinking on requests it can answer directly. Until you make that switch, configure extended thinking. The Claude API sends this message as a 400 `invalid_request_error`.